Comparison done, the developer behind a parking garage operator's permit tools finds that every active signing authority is still needed somewhere, yet room is required for another one.

On a Claude Enterprise MCP tunnel, when each non-revoked certificate authority (CA) under **Certificates** also appears on the list of CAs in use, the Owner revokes nothing. Revoking one would make requests fail immediately on the install that depends on it.

Room is made by removing a cluster or host whose CA no other install shares. If the garage operator's test cluster has a CA all to itself, that cluster is a candidate; a cluster whose CA another install also uses is not. When no cluster or host fits, or the tunnel has a single install, the developer contacts their Anthropic account team. These instructions cover research preview tunnels only on release 3.0.0 or later.